Overlap probes are the single branching point of the model × effort cost walk, the eval-driven search over Claude model tiers and effort levels for the cheapest cell that clears a quality floor. They apply after tier k has failed at one effort level and then passed at a higher one. Cells of tier k-1 may still be probed at that stage, provided they project under c*, the cost of the incumbent (the current best passing cell). The comparison sets the smaller model working hard against the smarter model barely trying.